Long-only, long/short and market-neutral portfolios can all have their return and risk broken down through Claude when it is connected to the Omega Point investment platform. The breakdown can be made by factor, by sector, by theme, by macro or by crowding. On the Claude marketplace, the Omega Point connector's listing calls this capability "Performance & risk attribution."